**The owner-reference loop without `secrets,`**

The owner-reference loop, step 6 of moving self-hosted Claude Managed Agents sandboxes on GKE to the Agent Sandbox `v1beta1` API, edits Secrets along with volumes, pods, and services. Where an admission policy rejects those Secret edits, drop `secrets,` from the resource list:

```bash
for object in $(kubectl -n cma get pvc,pods,services -o jsonpath='{range .items[?(@.metadata.ownerReferences[0].apiVersion=="agents.x-k8s.io/v1alpha1")]}{.kind}/{.metadata.name} {end}'); do
  kubectl -n cma patch "$object" --type=json -p '[{"op":"replace","path":"/metadata/ownerReferences/0/apiVersion","value":"agents.x-k8s.io/v1beta1"}]'
done
```

That shortened loop creates a manual chore. Each time a sandbox that predates the move is deleted, remove the Secrets whose names begin with `<sandbox-name>-nonce`, or that sandbox's session can't receive a replacement.